**ai-crm-operator**

`ai-crm-operator` is included in AI CRM by MakeBox, a plugin on the Claude marketplace that works through MakeBox MCP. According to its listing, it assists with contacts, conversations, scheduling, opportunities and supported workflows. Two limits appear in that description: the work happens in an authorized MakeBox CRM (customer relationship management) location, and the workflows are the supported ones.